A support bot whose developer wants to rein in thinking might try `thinking: {type: "disabled"}` first and a small `budget_tokens` value second. On Claude Opus 5.5, Claude Sonnet 5.6 and Claude Opus 5.6, both attempts end in a Claude API 400: `"thinking.type.disabled" is not supported for this model`. The working approach drops `thinking` from the request and picks an effort level. When none is chosen, `medium` applies. The field that sets thinking depth on these three models is `output_config.effort`.